**Designing an idle timer for Claude Opus 5.6 and Claude Sonnet 5.6 streams**

An idle timer that resets only on nonempty text can fire during a thinking phase. The reason is that Claude Opus 5.6 and Claude Sonnet 5.6 hold a thinking block's summary, when the block has one, until the thinking is over. Nothing readable from the summary reaches a Claude Messages API streaming client before then. To keep the client from timing out, let the timer also reset on events with an empty `thinking` string, which are deltas of type `thinking_delta`.